**Q: I came across something called "Rill" in the Claude marketplace. What is it?**

Rill is a plugin listed in the Claude marketplace that provides skills for working with the Rill business intelligence platform. The listing describes it as "Skills for developing and querying projects in the Rill business intelligence platform." That covers two kinds of work: building a Rill project, and running queries against one. The name therefore refers to two related things. The Rill platform is the business intelligence tool in which projects are built, and the Rill plugin is the package of skills that teaches an agent how to develop and query those projects.